Updating a rate in the Claude for Manufacturing `onboarding` skill is triggered by requests such as "update our labour rate," "change our margin" or "our burden went up." These re-run Step 10, the commercial rates step, for the named rates only and repeat none of Steps 1 to 9. After a yes, Claude writes only the `### Commercial rates` section. A rate set in the environment cannot be changed this way; Claude is to say by name that it is set in the environment and that the variable is where it changes.